**I heard that managers on the Claude Code team were expected to ship code before managing anyone. Is that accurate?**

That matches what Fiona Fung described at Code w/ Claude SF 2026. Fung, Director of Engineering for Claude Code and Claude Cowork, said that when she joined Claude Code she wanted every manager to start out as an individual contributor (IC), learn to be an effective engineer on the team by shipping, and understand what it is like to be an engineer at Anthropic. This served the principle of keeping the team as flat as possible. The team had one overall mission across Claude Code and Claude Cowork. Managers supported pods of work, the team's small sub-teams, while keeping the team agile so people could move to where the work was.